**Q: My Mac app's Zoom integration is broken and I don't know where to begin. What does the Zoom plugin's preflight checklist have me look at first?**

It starts with the integration surface, meaning which way your app actually connects to Zoom. The first check in the Meeting SDK macOS 5-Minute Preflight Runbook, from the partner-built Zoom plugin in the anthropics/knowledge-work-plugins repository, is to confirm that you are on a Meeting SDK embed path for macOS and not relying only on a REST `join_url`. The same check carries a note about wrapper platforms, which the runbook lists as Web, React Native and Electron: these require extra runtime and bridge checks. If your app is built on one of them, add those checks.